A recruiting coordinator sends out offer letters and then checks by hand, several times a day, whether candidates have signed. She asks her operations lead whether an AI assistant could run the signing steps and keep an eye on where each letter stands.

The operations lead points to Zoho Sign, a connector in the Claude marketplace for electronic signatures. According to its listing, the Zoho Sign MCP connector can automate signing workflows and monitor document status. Those two abilities match her two requests.

A condition is attached to both. The listing's sentence reads: "With the required permissions, it can automate signing workflows and monitor document status." The lead therefore tells her that the automation and the status monitoring depend on the connector having those permissions, and that they need to be in place before she counts on it for the offer letters.